Claude Cowork's built-in browser is Claude's browser and is separate from the one the user browses with. Anthropic summarized the arrangement as "It's Claude's browser, not yours" in its August 26, 2026 announcement. The company says that when Claude works in the built-in browser, it never sees the user's tabs, bookmarks, or passwords.